**Porting guide: moving Claude streaming code from Python to another Anthropic SDK**

Teams often prototype against the Claude Messages API in one language and ship in another. The Python prototype below prints text from `claude-opus-5-6` piece by piece by iterating `stream.text_stream` inside a `with` block:

```python
client = anthropic.Anthropic()

with client.messages.stream(
    max_tokens=1024,
    messages=[{"role": "user", "content": "Hello"}],
    model="claude-opus-5-6",
) as stream:
    for text in stream.text_stream:
        print(text, end="", flush=True)
```

Two names need translating in a port. The first is the streaming call, which holds the HTTP connection open with server-sent events. The second is the message-accumulation helper, which gathers every event of the stream into one complete `Message` object.

| SDK | Streaming call | Accumulation helper |
|---|---|---|
| Python | `.stream()` | `stream.get_final_message()` |
| TypeScript | `.stream()` | `stream.finalMessage()` |
| Ruby | `.stream()` | `stream.accumulated_message` |
| Java | `.createStreaming()` | `MessageAccumulator` |
| C# | `.CreateStreaming()` | `.Aggregate()` |
| Go | `.NewStreaming()` | `message.Accumulate()` |
| PHP | `->createStream()` | `MessageAccumulator` |
| Rust | `.create_stream()` | `.accumulate()` |

Watch the near-duplicates: Java's call starts with a lowercase letter and C#'s with a capital, while PHP's ends in `Stream`, not `Streaming`. Go and Rust differ the same way in their helpers, `message.Accumulate()` against `.accumulate()`.

The SDKs also differ in the choices that they give. Python and TypeScript each offer multiple ways to stream, and Python streams can be either sync or async. PHP provides streaming through `createStream()`. Each SDK's own documentation covers the details for its language.